**Q: Where do the model name and output limit go for a batched Claude call in Rust? I reached for `MessageCreateParams` out of habit.**

That habit picks the wrong type. A request in the Message Batches API takes a `BatchCreateRequestParams` in the Anthropic Rust SDK, not a `MessageCreateParams`. Model, messages and token limit are all set on its builder:

```rust
let prompt = "Summarize Macbeth";
let params = BatchCreateRequestParams::builder()
    .model("claude-opus-5-6")
    .messages([MessageParam::user(prompt)])
    .max_tokens(16000)
    .build();
```

This example asks `claude-opus-5-6` to answer one user message with a limit of 16000 tokens, and `.build()` finishes the value. The type is imported from `anthropic::types::messages::batches`. Next, hand `params` to `BatchCreateRequest::builder()` together with a `custom_id`, which produces one entry of the batch.